Who opens a co-browsing session, the person asking for help or the support agent? In the most common Zoom Cobrowse SDK production flow, the customer goes first and the agent follows. A session is created or recorded on the backend, a customer JWT comes back from that backend, and the SDK on the customer's page then starts up and receives a PIN. The customer role is identified by `role_type=1`. This ordering comes from zoom-cobrowse-sdk, a skill in the partner-built Zoom plugin kept in the anthropics/knowledge-work-plugins repository on GitHub.